**Claude's ClinicalTrials.gov connector: locating principal investigators**

Claude's ClinicalTrials.gov connector can locate investigators in a therapeutic area as part of protocol design work. A sample prompt is:

"Find principal investigators at academic medical centers conducting immunotherapy trials"

The connector includes a tool named `search_investigators`, which identifies principal investigators and research sites running trials in specific therapeutic areas. It returns investigator names, roles, institutional affiliations, facility locations and associated trial information, which serve site selection and investigator verification. The prompt is one of the examples for the Systematic Protocol Design & Endpoint Benchmarking use case.